# One preview frame, in order: Zoom Video SDK to a WPF window

This sequence traces a self-preview frame through the WPF pattern in the Zoom plugin's Video SDK Windows guide, published in Anthropic's knowledge-work-plugins GitHub repository. The frame crosses four layers.

1. **Native SDK.** `videosdk.dll` issues a callback with raw `YUVRawDataI420` data.
2. **C++/CLI wrapper.** `ZoomSDKManager`, the native-to-.NET bridge, is reached through a `gcroot<T^>` reference and converts YUV to RGB, producing a Bitmap. Up to here the flow is the same as in WinForms.
3. **C# interop receives it.** `ZoomSDKInterop` is subscribed to `_sdkManager.PreviewVideoReceived` and gets the Bitmap as `e.Frame`.
4. **Conversion.** The handler passes `e.Frame` to `ConvertBitmapToBitmapSource`, which uses a PNG stream to produce a BitmapSource, the WPF frame type. A WriteableBitmap is the guide's alternative route. Either way, `Freeze()` makes the result safe across threads.
5. **Re-raise.** The interop layer fires its own `PreviewVideoReceived` event with `new VideoFrameEventArgs(wpfFrame, "self")`, where `wpfFrame` is the converted frame.
6. **Thread check.** In `MainWindow.xaml.cs`, `OnPreviewVideoReceived` calls `Dispatcher.CheckAccess()`. A false result makes the handler queue itself again with `Dispatcher.BeginInvoke` and return.
7. **Throttle.** On the UI thread, the handler limits updates to about 30 fps. It returns early when `DateTime.Now - _lastPreviewVideoUpdate < _videoUpdateInterval`, so that frame is not displayed. Otherwise it sets `_lastPreviewVideoUpdate = DateTime.Now`.
8. **Display.** Provided the frame is not null, the handler assigns `SelfVideoImage.Source = e.Frame`, setting the `Source` of a WPF Image control.